The config file for a museum's audio-guide script generator has one setting called `API_DATE`. A new maintainer notices two dated strings in the project's notes, `2026-10-21` and `server-side-fallback-2026-07-01`, and assumes they are rival values for that one setting. She plans to keep whichever is newer.

The strings belong to two separate headers of the Claude API, each with its own job. `anthropic-version` is required and holds the API version, `2026-10-21`. `anthropic-beta` holds beta feature IDs and is required only when a request uses a beta feature. The ID `server-side-fallback-2026-07-01` is one of these: it goes with refusal fallbacks, which rerun a request declined on `claude-fable-5-2` on a fallback model.

A request that uses the beta carries both lines:

```bash
-H "anthropic-version: 2026-10-21" \
-H "anthropic-beta: server-side-fallback-2026-07-01"
```

A request with no beta feature keeps the first line and has no need of the second. She splits `API_DATE` into two settings, one mandatory and one optional.